A member of a Claude Team or Enterprise organization may want to use a service that the admin hasn't provisioned for everyone. Central provisioning doesn't rule this out. The scope of Enterprise-managed auth is the set of connectors enabled for the organization, and individuals can still connect further services for themselves alongside that set. Those individually added connections are called personal connectors.